An organization's connectors can be read from Go in two ways: as a page of results from GET /v1/organizations/connectors, or one at a time from GET /v1/organizations/connectors/{connector_id}. Neither call changes anything, and the resource has no method that creates, updates or deletes a connector. The Anthropic Go SDK exposes these two beta operations as `List` and `Get` on `client.Beta.Organization.Connectors`:

```go
client.Beta.Organization.Connectors.List(ctx context.Context, params anthropic.BetaOrganizationConnectorListParams) (*pagination.PageCursor[anthropic.BetaConnector], error)
client.Beta.Organization.Connectors.Get(ctx context.Context, connectorID string, params anthropic.BetaOrganizationConnectorGetParams) (*anthropic.BetaConnector, error)
```